It is late, a ferry timetable assistant will not start, and the on-call developer sees a `ValueError` about a missing region. The app calls Claude through Amazon Bedrock and was just moved to the `anthropic` Python SDK 1.x. Typing in a familiar location name looks like a ten-second repair.

A guessed value is the wrong fix. On 0.x, `AnthropicBedrock()` warned and fell back to `us-east-1` when nothing was configured, and 1.x raises in that case. Hardcoding the old default is correct only once someone confirms that the application was actually running on it:

```python
# Only after confirmation that the 0.x implicit default was in use
client = AnthropicBedrock(aws_region="us-east-1")
```

Until then, the developer records the call site as needing `aws_region=` or `AWS_REGION` and asks the service's owner which region is intended.